**We changed the server URL on our Claude connector's listing, and file transfers stopped. The hosts were already approved, so why do they say Paused?**

Approval of file hosts is tied to the server URLs your Connectors Directory listing had at the time of approval. Adding a server URL or changing one puts the hosts into **Paused**, and Claude stops transferring files, both uploads to your tools and downloads from them.

To fix it, open your connector at claude.ai/directory/manage, go to **File hosts** on the **Settings** tab, and click **Request a review**. That asks Anthropic to approve the hosts for the new URL. Account for this pause whenever you plan a URL change.